# Questions and answers: choosing colors for a Code tab mod

*These answers cover Claude Code mods that recolor the Claude Desktop app's Code tab, a feature that needs Claude Code v2.1.324 or later in that tab.*

**Can I get new colors without writing code?**
Yes. In a local Code tab session, tell Claude the colors you want, for instance `make a mod that makes the app cream in light mode and dark brown in dark mode`. Answer what Claude Code asks about the mod's files and hot reloading, and the tab changes color once the mod loads. For a tweak, tell Claude what should change.

**In a mod I write myself, which names control which colors?**
The `makeColors` function, which builds a theme from a few hex colors, accepts a `label` plus `light` and `dark` objects. Each mode has this shape in JavaScript:

```javascript
gray: { anchors: { 'surface-0': '#efe6d3', 'text-primary': '#2a241d', 'text-muted': '#6a5f50' } }
```

The background comes from `surface-0`, main text from `text-primary`, and faint text from `text-muted`. Write every value as six hex digits.

**Where does the title bar color go?**
For a session opened in its own window, add `bg-title-bar` to the light and dark colors that `makeColors` returns. With `theme` taken from `const { theme } = makeColors({...})`, place these lines immediately after the call:

```javascript
Object.assign(theme.inputs.light, { 'bg-title-bar': '#1d5fd1' })
Object.assign(theme.inputs.dark, { 'bg-title-bar': '#7fb0ff' })
```

**Which Desktop version supports that?**
Claude Desktop v19.28495.1 or later does. If you use a third-party provider, you need v19.56994.1 or later.

**Why does my strong blue look so pale?**
That is expected. The app applies only a small amount of the `bg-title-bar` color, so the two values above produce a faint blue title bar.